**Two engineers plan an AWS rollout of Claude Haiku 5.5**

**Priya:** Our message router lives on AWS. Does that leave us one way to reach Claude Haiku 5.5?

**Tomás:** It leaves three. There's Amazon Bedrock, there's Amazon Bedrock (bedrock-runtime), and there's Claude Platform on AWS.

**Priya:** Same model string for each?

**Tomás:** No. Bedrock takes `anthropic.claude-haiku-5-5`, bedrock-runtime takes `global.anthropic.claude-haiku-5-5`, and Claude Platform on AWS takes plain `claude-haiku-5-5`. We should pick the offering before touching the config.

**Priya:** How long can we count on the model being around?

**Tomás:** Its release date was October 7, 2026, and the retirement commitment reads "not sooner than October 7, 2027". That is a year from release at the minimum.

**Priya:** So I put a shutdown on the calendar for that day?

**Tomás:** Mark it as the earliest date that retirement could happen. The wording sets a lower bound.

**Priya:** Our shared request builder fills in `temperature` and `top_p` on every call. Can it stay as it is?

**Tomás:** Not for this model. With Claude Haiku 5.5 you omit both of those, and `top_k` as well. I'll add a branch that skips all three sampling parameters.

**Priya:** Last item. My director asked what safety testing the model went through.

**Tomás:** Send her the Claude Haiku 5.5 system card. That's where Anthropic documents the safety evaluations along with the deployment decisions for the model.